The Advanced level of Anthropic's Prompt Engineering Interactive Tutorial - Bedrock Edition, kept in the anthropics/courses GitHub repository, includes the last two numbered chapters of the nine-chapter course. Chapter 8 is called Avoiding Hallucinations. Chapter 9 is called Building Complex Prompts (Industry Use Cases). Both follow the Beginner and Intermediate chapters in a course meant to be taken in order.